Two Learning Commons Knowledge Graph calls give the `k12-lesson-plan-creation` skill its sub-skills and misconceptions for a math lesson:

```
find_learning_components_from_standard(caseIdentifierUUID)
find_misconceptions_for_standard(caseIdentifierUUID, subject="Mathematics")
```

From the first, Claude takes up to 5 sub-skill descriptions, which serve as SWBAT ("students will be able to") bullets and as look-for row labels in the observation template. From the second, it takes the 3 most relevant misconceptions, keeping only the student behavior and the teacher move, rewritten in its own words. With no misconception results, it drafts 3 from training knowledge.